**Q: I think the variance command in Anthropic's Finance & Accounting plugin can compare against budget as well as a prior period. Am I remembering that correctly?**

You are. The README of the Finance & Accounting plugin in anthropics/knowledge-work-plugins shows `/variance-analysis` used both ways:

```
/variance-analysis revenue 2024-Q4 vs 2024-Q3
/variance-analysis opex 2024-12 vs budget
```

The first example analyzes revenue variances between two quarters. The second investigates operating expense (opex) variances for a sample month against budget. In each case the basis of comparison comes after `vs`.

The example workflow ends with a step for the person running it: the user reviews the waterfall analysis and provides context on any unexplained variances.